**Already subscribed to the idle webhook. What else is worth adding?**

*`session.status_idled` is the only Claude Managed Agents webhook we listen to. Which others catch real problems?*

Five more are useful for monitoring in the Managed Agents beta, and they cover three kinds of trouble:

- **Sessions that hit a limit or end:** `session.budget_reached` tells you a session reached its budget, and `session.status_terminated` tells you it terminated.
- **Scheduled runs:** `deployment_run.failed` and `deployment.paused` show scheduled runs that fail to start a session.
- **Credentials:** `vault_credential.refresh_failed` reports an MCP OAuth credential that cannot refresh.

Whichever ones you add, verify the signature on each delivery. Deliveries can also be missed, so keep a scheduled listing of your sessions as a backup.